**Docstrings are just for humans, so I was going to strip them from the functions I give Claude as tools. Any harm?**

Keep them if you use the tool helpers in the Anthropic Python SDK. For tool use, also known as function calling, those helpers let you write a tool as a pure Python function, and the `@beta_tool` decorator generates the tool's schema from two things: the function signature and the docstring. The docstring is therefore an input to the tool definition.

```python
from anthropic import beta_tool


@beta_tool
def get_weather(location: str) -> str:
    """Get the weather for a given location.

    Args:
        location: The city and state, for example, San Francisco, CA
    """
    return "Sunny"
```

`beta_tool` is imported directly from the `anthropic` package. The decorated function then goes in the `tools` list of `client.beta.messages.tool_runner`.